**Access audit checklist: who can call the Claude API as this Idira SWA workload?**

Use this list to audit a Kubernetes workload that authenticates through Workload Identity Federation with Idira Secure Workload Access (SWA). SWA issues the workload a JWT-SVID, a short-lived token with its SPIFFE ID, and a federation rule decides whether Anthropic trades it for an access token. The relevant rule fields look like this:

```json
{
  "match": {
    "subject_prefix": "spiffe://prod.example.com/k8s-nodegroup/ns/my-namespace/sa/my-service-account",
    "audience": "https://api.anthropic.com"
  },
  "target": {
    "type": "service_account",
    "service_account_id": "svac_..."
  },
  "token_lifetime_seconds": 600
}
```

- [ ] **Subject.** `subject_prefix` contains the complete SPIFFE ID. A `*` is acceptable only where part of the ID changes.
- [ ] **Audience on the token.** The workload requests its JWT-SVID for `https://api.anthropic.com` and nothing else. Flag any token that also names another service, since that service could hand the token to Anthropic. A rule with no `audience` field still checks for the Anthropic value.
- [ ] **Rule-to-account mapping.** Each Anthropic service account has one rule. A workload needing different access has been given a fresh rule and a fresh service account.
- [ ] **Access token duration.** `token_lifetime_seconds` is set on the rule, limiting how long issued access tokens last.
- [ ] **Socket exposure.** This item applies when the workload uses a token provider, a function that fetches the JWT-SVID from the SWA Agent. The application container mounts `/tmp/swa-agent/public` at the same path through a `hostPath` volume, and `SPIFFE_ENDPOINT_SOCKET` equals `unix:///tmp/swa-agent/public/api.sock`. On VMs and bare metal, the value is `unix:///run/swa-agent/api.sock`. List the processes that can reach the socket, and limit them: whichever can fetch this workload's JWT-SVID can call the Claude API under its identity.